An events agency compares venue proposals with Claude, loading six long proposals into each request. A developer on the team wonders whether moving the question from the first line to the last is worth a change to the template.

For long context prompts, meaning those with large documents or data-rich inputs of 20k+ tokens, the position matters. With current Claude models, including Claude 4.6 and later models and Claude Haiku 4.5, putting the query at the end can improve response quality by up to 30 percent in tests, especially with complex, multidocument inputs. Six proposals that must be weighed against each other match that description. The 30 percent figure is an upper bound seen in tests.

The developer places all six proposals at the top of the prompt and ends it with the question: "Which venue best fits a 300-person conference?"